Overnight, when nothing changes in the document store, the connection between Yuki Tanaka's dashboard and its Model Context Protocol (MCP) server drops. The dashboard listens on the response stream of a `subscriptions/listen` request, a Server-Sent Events (SSE) stream that stays open for change notifications.

Quiet periods let intermediaries or client idle timeouts close such a connection. For long-lived Streamable HTTP streams, and the `subscriptions/listen` stream in particular, servers are encouraged to periodically emit an SSE comment line as a keep-alive. A comment line begins with a colon:

```
:\r\n
```

It carries no event data. Yuki adds a periodic comment line on the server and then checks the dashboard's parser, because clients must ignore these lines and must not treat them as malformed input.